# How Zoom Phone granular OAuth scopes are named

The partner-built Zoom plugin in the anthropics/knowledge-work-plugins repository is a Claude plugin for planning, building and debugging Zoom integrations. Its file `skills/oauth/references/granular-scopes.md` pairs Zoom API endpoints with granular scopes, the OAuth scope strings listed for each individual endpoint.

A Zoom Phone scope follows the pattern `phone:<action>:<resource>`, and most carry a further suffix, `:admin` or `:master`. The action is one of four words: `read`, `write`, `update` or `delete`. In the Group Call Pickup, Groups, IVR, Inbound Blocked List and Line Keys groups, every endpoint appears with both an `:admin` and a `:master` variant.

Three small groups show the pattern clearly.

In **Groups**, the resource `group_policy` takes two actions. Getting group policy details needs `phone:read:group_policy`, and updating group policy needs `phone:update:group_policy`. Getting group phone settings uses a separate resource, `phone:read:group_setting`. All three are written with `:admin` or `:master`.

In **IVR**, the single resource is `auto_receptionist_ivr`. Getting an auto receptionist IVR calls for `phone:read:auto_receptionist_ivr:admin` or `phone:read:auto_receptionist_ivr:master`. Updating it calls for `phone:update:auto_receptionist_ivr:admin` or `phone:update:auto_receptionist_ivr:master`.

In **Line Keys**, the resource is `line_keys`. The scope `phone:read:line_keys` gets line key position and settings information, `phone:update:line_keys` batch updates that information, and `phone:delete:line_keys` deletes a line key setting. This group shows why the suffix is usual but not universal: each of the three line key scopes is listed bare, as well as with `:admin` and with `:master`.